An admin connecting PingOne or PingFederate to Claude needs an ACS URL, an Entity ID and, where SCIM provisioning is used, SCIM credentials. A request to Support is the wrong route for getting them. All of these values appear in Claude's Identity and access settings, inside the WorkOS setup flow for single sign-on.